For a quarterly report, a data analyst named Rafael needs more than a basic record of each item. He has a list of IDs and wants the analysis, interaction data and scoring attached to each one loaded into his warehouse.

The Zoom Revenue Accelerator API returns this data through three GET requests under `/zra/conversations/{conversationId}/`:

```
GET /zra/conversations/{conversationId}/content_analysis
GET /zra/conversations/{conversationId}/interactions
GET /zra/conversations/{conversationId}/scorecards
```

The `content_analysis` path gets the conversation's content analysis (operation ID `getConversationContentAnalysisById`). The `interactions` path gets its interactions (`getConversationInteraction`), and `scorecards` gets its scorecards (`getConversationScorecardsById`). They are separate operations, so Rafael makes one request per kind of data for each conversation ID. The Revenue Accelerator reference in the Zoom plugin, a partner-built Claude plugin in the anthropics/knowledge-work-plugins repository, lists them under the Conversations tag and marks the matching `/iq/` paths deprecated.